**The Activity page in Claude Tag admin settings**

**Activity** is a page in the admin settings for Claude Tag, which is Claude working inside a team's Slack channels. It is available to Owners. The page lists three kinds of things: scheduled work, memory files, and network events. It is not a conversation log, so the individual messages people send Claude do not appear on it. Spend is reported elsewhere, on the Claude Tag analytics page, by channel and by kind of work.